**Shipping a site from the same place it is written**

Marta builds a booking website for a chain of climbing gyms. She writes most of it with Claude Code, Anthropic's coding tool, and hosts it on Vercel, a deployment platform. She wonders whether something exists that would let her publish and look after the site from the place where she already writes it.

The Claude plugin marketplace on claude.com lists a plugin named Vercel, with the tagline "Build and deploy web apps and agents." Its purpose matches her question: it lets developers deploy and manage their applications on Vercel directly from Claude Code. Once Marta has the plugin installed, she can push the booking site to production by running a slash command in Claude Code:

```
/deploy
```

She can also say "deploy my app to Vercel" to trigger the same capability.